**How to print Claude's reasoning about a tool result (Python, Messages API)**

Interleaved thinking, the reasoning Claude does between tool calls, is on by default in the Messages API as part of adaptive thinking. To read it, set `display` to `"summarized"` and look at the thinking blocks in every response of your tool loop. The Python SDK request below hands Claude Opus 5.6 a tool result, and the response can begin with thinking about that result.

```python
client = anthropic.Anthropic()
tool_use_id = "toolu_01D7FLrfh4GYq7yT1ULFeyMV"

response = client.messages.create(
    model="claude-opus-5-6",
    max_tokens=16000,
    thinking={"type": "adaptive", "display": "summarized"},
    tools=[{
        "name": "get_record",
        "description": "Get a product or supplier record by ID.",
        "input_schema": {
            "type": "object",
            "properties": {"id": {"type": "string"}},
            "required": ["id"],
        },
    }],
    messages=[
        {"role": "user",
         "content": "Will product MUG-7 sell out before a reorder lands?"},
        {"role": "assistant", "content": [{
            "type": "tool_use", "id": tool_use_id,
            "name": "get_record", "input": {"id": "MUG-7"},
        }]},
        {"role": "user", "content": [{
            "type": "tool_result", "tool_use_id": tool_use_id,
            "content": "stock: 140, sales by week: 20, 35, 61, "
            "suppliers: SUP-2, SUP-5",
        }]},
    ],
)

for block in response.content:
    match block.type:
        case "thinking" if block.thinking:
            print(f"Thinking: {block.thinking}")
        case "tool_use":
            print(f"Tool call: {block.name}")
        case "text":
            print(block.text)
```

The three messages are the user's question, Claude's first response with its `tool_use` block, and a user message whose `tool_result` repeats that block's ID in `tool_use_id`. The loop prints thinking only when the block has text, prints the tool's name for a new call, and prints any answer text.

The assistant message here is written out by hand. In a real loop, it is Claude's earlier response returned whole, with any thinking blocks it held. The same rule covers each later round: when you deliver the next tool result, include the complete previous response.